The claude.ai marketplace sync requires plugin names built from lowercase letters, digits, and hyphens. An owner of a Claude Code plugin marketplace can find names outside that form by running `claude plugin validate`, then rename them. The validator classes the problem as a warning and lists it under `plugins[N] plugin.json → name` with the text `Plugin name "<name>" is not kebab-case`.